An IT administrator at an energy company keeps an inventory of every add-on that colleagues use with Claude. An analyst has asked for a certification company's plugin, and the administrator needs the exact names of the tools it brings.

The plugin is Isometric, from a company that calls itself the agentic certification platform for the industrial economy. Its Claude marketplace listing names 13 tools:

- `how_to`
- `isometric_docs_get`
- `isometric_docs_list`
- `me`
- `openapi_documents_get_object`
- `openapi_documents_list_objects`
- `protocols_analyze`
- `protocols_get_content`
- `protocols_get_metadata`
- `protocols_list`
- `skills_get`
- `skills_list`
- `submit_feedback`

For the inventory, the administrator can group them by prefix: four begin with `protocols_`, two with `isometric_docs_`, two with `openapi_documents_`, and two with `skills_`. The remaining three are `how_to`, `me` and `submit_feedback`.